Which module does a Rust program import to call Claude on AWS? A developer writing a warehouse shift-handover summarizer has AWS credentials ready and needs the answer before writing any code.

With the Claude API Rust SDK (beta), Amazon Bedrock support starts with a Cargo feature:

```bash
cargo add anthropic --features bedrock
```

A client for the `bedrock_mantle` module is then built from the environment, with a region:

```rust
let client = anthropic::platforms::bedrock_mantle::ClientBuilder::from_env()
    .region("us-east-1")
    .build()?;
```

The choice of model can change the module. Some models are offered on `bedrock-runtime` only, and Claude Opus 5.6 is one of them. For those, the summarizer has to use the `bedrock` module in place of `bedrock_mantle`. Each module's setup is shown in the crate's `src/platforms/<module>/mod.rs`, so the developer can read the `bedrock` one there if the summarizer will run Claude Opus 5.6.